The `close` event on the Zoom RTMS signaling WebSocket has its own listener in the RTMS lifecycle guide of the partner-built Zoom plugin (anthropics/knowledge-work-plugins), in addition to the handler for the `rtms_stopped` webhooks. The callback receives a `code` and a `reason`, and the example logs both. A comment marks this callback as the place to implement reconnection if it is needed.

```javascript
signalingWs.on('close', (code, reason) => {
  console.log('Signaling closed:', code, reason);
  // Implement reconnection if needed
});
```